Moving from a personal Claude account to a Team or Enterprise plan account needs a logout and a fresh login with the other address if the two use different emails. If both share one email address, the user picks the account from a menu where a check mark shows which is active. That menu opens by clicking the user's initials in the bottom left corner of Claude.